**How to review changes with `/diff` in Claude Code**

The `/diff` command comes from the `diff` mod, a plugin built into Claude Code whose code lives under `mods/diff` in anthropics/claude-code.

1. **Open the pane.** Type `/diff`. The session's uncommitted changes appear beside the transcript, a row per changed file with all the hunks below, and the transcript records `Diff panel shown`. If the session has no git repository, `/diff` says so and opens nothing.
2. **Move around.** The wheel scrolls the hunks three rows a tick under a fixed header and file list. Over a list longer than its eight rows, it moves one file a tick. Click a row to bring that file's hunks to the top, or scroll the list with `ctrl+up`/`ctrl+down` or `opt+up`/`opt+down`.
3. **Choose a base.** Press `ctrl+x b` to move on to the next comparison base. The working tree is compared against HEAD split at the session's start (the default), against plain HEAD, or against the merge-base with the default branch. A base other than the session's is named on the line under the header, and the choice is saved per repository.
4. **Unfold what is set apart.** Files changed before the session began, along with noise such as lockfiles, generated files and test files, sit in a separate folded listing until you ask for them.
5. **Look at an earlier turn.** The picker swaps the working tree for one past turn's edits, read from the session's messages. It lists 63 turns at most, in pages.
6. **Ask about a file.** Its ask button arms it, and its hunks go with your next prompt as context, one time. A past turn's files have no such button.
7. **Close it.** Type `/diff` again, which leaves `Diff panel hidden`.